Before each reply ends, a screenwriting tool makes its agent zip every scene file and upload the archive, then unpack it when the writer returns. The developer built this after seeing sandboxes shut down between messages.

On Kubernetes and Docker Compose, self-hosted Claude Managed Agents already handle this. Each session has its own volume for `/workspace`, the agent's working directory. The sandbox stops once the session is idle, and the next sandbox finds the same files in place. The zip routine is unnecessary for getting from one turn to the next.

Volumes are not permanent, though. On Kubernetes, where this tool runs, a volume stays until its session ends or passes an idle limit that you set. Choose that limit to suit how long writers step away, and export finished scripts before a session ends.